**Q: I figured a Claude Code mod could import any package by name, like a normal Node project. Can it?**

It can't. A mod, which is a Claude Code plugin whose entry file is a hooks module, may import only from files inside its plugin directory, and it must use a relative path to do so:

```javascript
import { name } from './file.js'
```

A bare import is one that gives a package name instead of a path, and exactly one is allowed: `claude-code`, which supplies types and a few helpers. Files located outside the plugin directory are not importable. The restriction is one of the rules that let static analysis find every hook and call, and `claude plugin validate` runs that analysis without starting a session. Use Claude Code v2.1.287 or later for mods.